A retail chain's systems engineer, Owen, has many stockrooms registered as Zoom Phone common areas and a template he wants pushed onto them. His app already holds the write permission used for adding common areas, and he asks whether that is the right one for this call.

The listed permission is a different one. In the anthropics/knowledge-work-plugins repository, the partner-built Zoom plugin carries a granular scopes reference that gives each Zoom API endpoint its OAuth scope, the permission string an app requests. According to it, "Apply template to common areas" has a scope of its own, in two variants:

```
phone:write:apply_template_to_common_areas:admin
phone:write:apply_template_to_common_areas:master
```

By contrast, `phone:write:common_area:admin` and `phone:write:common_area:master` are listed for "Add a common area" and "Generate activation codes for common areas". Owen adds the template scope to his app's list.